**Q: If my local Cowork session is set to skip all approvals, I assume the Artifact tool will just read whichever file on my machine it's pointed at, without asking?**

That assumption stopped holding with Claude Code 2.1.268. In local Cowork sessions set to skip all approvals, the Artifact tool now refuses two kinds of local file: one that lies outside the session's folders, and one that sits behind a symlink. Previously the tool would read such a file without asking. The outcome in these cases is now a refusal, even though approvals are being skipped.